**Is attaching a bucket under Enterprise Frontier Safeguards a synchronous thing? I assumed a successful response meant data was already flowing to it.**

It isn't synchronous. With Enterprise Frontier Safeguards (EFS, in beta), customer-owned storage keeps a workspace's Sealed Safety Data in a bucket in your own cloud account, and the switch to that bucket happens some time after you make the change. For a workspace that had no bucket before, it usually takes effect within 10 minutes, but it can take longer.

During that window, two things are normal even when your Amazon S3 setup succeeded. New objects might not appear under `slab/` or `safeguards-data/slab/`, and Sealed Safety Data from that workspace's requests might go to Anthropic-managed storage. On Claude Platform, an existing Legacy Zero Data Retention workspace getting its first bucket is an exception to that second point.